Automatic updates head Anthropic's list of actions for small organizations, solo developers and open-source maintainers who have no security team. In "Preparing your security program for AI-accelerated offense," Anthropic advises turning them on for the operating system, the browser and every application that offers them. It describes this as "the single most effective action available" and notes that it requires no ongoing effort.